Not every user of a Claude Code plugin has a GitHub SSH key, and an author offering an earlier compatible release should plan for that. In Claude Code v2.1.323 or later, the earlier release is found by looking up git tags. If the plugin's source uses the `owner/repo` form, or is a relative path inside a marketplace that was added as `owner/repo`, keyless users should switch that lookup to HTTPS by setting this:

```bash
CLAUDE_CODE_PLUGIN_PREFER_HTTPS=1
```